A Claude plugin you didn't add yourself may show up in your plugins list in claude.ai or the Claude desktop app because a member of your Team or Enterprise organization shared it with you. Check its state before relying on it: some shares come turned on, while others stay off until you open the plugin and switch it on. Its place in your list lasts only while that person keeps sharing it.